Before a Claude API request can name its workspace, someone has to look up that workspace's ID. From code, call List Workspaces in the Admin API, and pass `include_default=true` if the one you want is the default workspace, which otherwise isn't returned. In a browser, open `platform.claude.com/settings/workspaces` in the Claude Console and read the **ID** column, where the default workspace already appears. The ID from either place goes into the `anthropic-workspace-id` header.